**Questions developers ask about the empty `input: {}` in Claude tool streams**

*My tool call shows `input: {}`. Did Claude send no arguments?*
Not necessarily. When the Claude Messages API streams a `tool_use` content block, the opening `content_block_start` event carries an empty object as `input`. It is a placeholder. The arguments follow in `input_json_delta` events, and each of those holds one piece of text in its `partial_json` field.

*Why is the placeholder an object when the pieces are strings?*
The two types differ on purpose. The empty object reserves the block's position in the content array, and the strings, joined in order, build the value that belongs there.

*Does `eager_input_streaming` change these events?*
No. Setting `eager_input_streaming` to `true` on a user-defined tool turns on fine-grained tool streaming, which skips server-side buffering and validation. The rules for collecting fragments are identical to those of standard tool-use streaming. Your assumptions about the outcome have to change, though: nothing on the server has checked the fragments, so the joined text might not be valid JSON.

*Must I join the fragments myself?*
Only in two situations. An Anthropic SDK that offers an accumulator helper, meaning code that concatenates the `partial_json` pieces for you, takes care of assembly. Manual accumulation is meant for an SDK without such a helper, or for a developer who wants full control over how the input is put together.

*When is the input ready to parse?*
At `content_block_stop`, when the block closes. Guard that parse, and look at the response's stop reason too, since `max_tokens` can end a response partway through a parameter.